**I have a local session ID from the Compliance API. Which URL returns the conversation, and is a special scope needed for it?**

Use the messages route. Local sessions (those run on Claude Enterprise users' machines) have three endpoints:

```
GET /v1/compliance/apps/sessions/local
GET /v1/compliance/apps/sessions/local/{session_id}
GET /v1/compliance/apps/sessions/local/{session_id}/messages
```

The first lists session metadata, the second returns metadata for one session, and the third returns that session's transcript. No extra scope is involved: all three require `read:compliance_user_data` on your Compliance Access Key. An Admin API key gets 403 Forbidden.

For throttling, these calls count only against the shared Compliance API rate limit. The second request budget that applies to the remote session endpoints does not apply here.